**Q: What auth options does Claude support for an MCP server, and how do I pick?**

Claude supports three: an API key, OAuth, and no sign-in. An API key is a long password for the server. OAuth is a standard that lets each person sign in with their own account. No sign-in leaves the tools open to anyone who has the server's URL, so it fits only when every tool is safe for anyone on the internet.

When your tools do need protection, ask whether they need to know who each user is. If you only need to block outsiders, use an API key, which takes less setup. If the server must also tell one person from another, use OAuth.